**`client.beta.organization.analytics.usage.list` for daily tokens by model (Python)**

`client.beta.organization.analytics.usage.list` calls the usage endpoint of Claude's beta Usage and Cost Analytics API from the Python SDK. This call returns one week of daily token usage per model. Matching the legacy Usage and Cost API's daily report takes three more steps: add `order_by=time&order=asc` to the request for chronological days, group the rows by `starting_at`, and insert zeros for absent days. Skip the zeros for recent days, whose data might not have arrived yet.

```python
import anthropic

client = anthropic.Anthropic()

rows = client.beta.organization.analytics.usage.list(
    starting_at="2026-09-01T00:00:00Z",
    ending_at="2026-09-08T00:00:00Z",
    time_bucket_width="1d",
    group_by=["model"],
    limit=1000,
)

for row in rows:
    print(f"{row.starting_at} {row.group.model}: {row.usage.total_tokens}")
```